Messages written after you share a chat from a classic Claude project (Team or Enterprise plans) stay out of the shared snapshot by default. To bring them in, open the chat's "Share" menu, look for "New messages since last shared", and click "Update" beside it. If you instead want the direct link to stop working, unshare the chat from the same menu: click the visibility dropdown and move it from "Shared" to "Private".